**Keeping users' memories apart**

In a multi-user application, one person's saved files need to be separated from another's, and access to them needs authentication. With the Claude API's client-side memory tool, this work falls to the developer: build per-user memory directories and authentication into your tool handlers. Adopting a reference implementation does not take care of it, since access control is not included in the memory tool's reference implementations.